Sampling, a Model Context Protocol (MCP) feature, was deprecated in specification revision 2026-07-28. The suggested migration was to stop relying on it and integrate directly with LLM provider APIs. During the deprecation window Sampling remains fully functional, but because the feature is scheduled for removal, new implementations should not add support for it and should use the direct integration instead.